**Q: I believe the browser toolset's right-click action can hit either a pixel position or a named element. Is that correct?**

That's correct. The `right_click` tool in the browser toolset of the Claude Platform's beta Messages API, with input type `BetaBrowserRightClickInput`, right-clicks at a viewport coordinate or on an element by reference. In this toolset, a viewport coordinate is a point measured in viewport pixels, the same frame as a full-viewport screenshot. An element reference is an identifier such as "ref_7" returned by an earlier `read_page` or `find` result; it is scoped to the tab that produced it and becomes stale after navigation or a major re-render. A call appears as a `BetaBrowserRightClickToolUseBlock` with `name: "right_click"`.